A database developer asks Claude to recover the export command it ran in a task last week, along with the row counts that the command printed. Claude returns the command but not the counts.

This matches what the search of other sessions reads in Claude Desktop on third-party (3P). Claude gets what the user and Claude wrote, the names of attached files, text that the user added to a message such as pasted text, and the names of the tools used with the paths of their files. It doesn't get the tools' results.

In Claude Desktop 20.24353.0 or later, Claude also gets the tools' input, such as commands and the text of files that Claude wrote. The app masks some passwords and keys in that input, but not all, and what Claude reads goes to the inference provider with the conversation.